To make an initial claim notification, send supplemental information or prepare a reservation of rights response, a legal team's template should state the policy number and coverage period, describe the matter or incident, lay out a timeline of events and include the requested coverage confirmation. These three kinds of insurance notification and their four template elements are defined in the legal-response skill, which Anthropic ships in its Legal Productivity Plugin under the command `/legal-response`.